The end-customer application for zero data retention (ZDR) on Covered Models, which a Claude Platform vendor's customer submits to Anthropic, is meant for a customer that meets all three conditions. It is an established company that Anthropic can verify from public records, it has a direct agreement with the vendor, and it uses the vendor's product for its own internal business use. Vendors should refer and send enrollment links only to end customers who need ZDR and are likely to qualify.